In unattended retry mode, known by the name `CLAUDE_CODE_RETRY_WATCHDOG`, Claude Code waits out 429 and 529 errors. A user who wants a ceiling on that wait has had one available since Claude Code 2.1.295, which introduced a companion setting for the purpose:

```
CLAUDE_CODE_RETRY_WATCHDOG_MAX_WAIT_MS
```